`openssl req -x509` generates the self-signed CA for a manual (no programmatic access) deployment of the Anthropic Helm chart for MCP tunnels, version 2.1.0, in research preview on Claude Platform. It creates an RSA 2048 key and a certificate valid for 3650 days. The three `-addext` options set extensions explicitly, so the CA satisfies the certificate requirements whatever the distribution's `openssl.cnf` defaults are.

```bash
openssl req -x509 -newkey rsa:2048 -nodes \
  -keyout data/ca.key -out data/ca.crt \
  -days 3650 -subj "/CN=mcp-tunnel-ca" \
  -addext "basicConstraints=critical,CA:TRUE" \
  -addext "keyUsage=critical,keyCertSign,cRLSign" \
  -addext "subjectKeyIdentifier=hash"
```